**Do PDFs force me off the Converse API on Amazon Bedrock?**

*Asked by an experienced AWS engineer:* Our whole Claude integration on Bedrock runs on Converse. A colleague insists that we have to rewrite it for InvokeModel before we can send PDF documents. Is that right?

**Answer:** Your colleague is mistaken on that point. On Amazon Bedrock's `bedrock-runtime` endpoint, Claude's PDF support is available through both of the endpoint's APIs, the Converse API and the InvokeModel API. Adding PDF input is therefore no reason to leave Converse. Do watch the size of what you send: Bedrock caps a request payload at 20 MB, and large documents can hit that cap before they use up the model's token limit.